`{target}` selects what gets removed by `DELETE /v1/organizations/plugins/{plugin_id}/installation_settings/{target}`, a Claude Enterprise Plugins API call for organization-owned plugins that requires the `write:plugins` scope. An installation setting controls who can use the plugin. With the literal `organization`, the call removes the plugin's own organization-wide setting. With a group's `rbac_group_` ID, it removes that group's setting, and the group's members fall back to the organization-wide value or to a setting held by another of their groups.